`claude_project_tags_updated` is the Compliance API activity type, listed by `GET /v1/compliance/activities`, for a change to the tags on a Claude project. `claude_project_id` is the tagged ID of the project. Two optional string arrays say what happened. `set_claude_project_tag_key_ids` holds the tagged IDs of the tag keys (labels such as a cost code) whose value on the project was set or changed, and `removed_claude_project_tag_key_ids` holds the tagged IDs of the keys whose value was removed from the project.